The Benchling integration in Claude supports cross-source comparison and insight summarization. A cross-source comparison prompt reads: "Compare the IC50 results from my last two Benchling experiments with recent PubMed articles on AAV stability." An insight summarization prompt reads: "Summarize the key findings from Benchling experiments and highlight how they align with external literature trends." Both combine internal Benchling data with public literature.